Where do you learn whether Anthropic approved your Linked billing app in the Claude Platform OAuth beta? The app's page in the Claude Console displays the result, and Anthropic usually emails it too, to whoever published the app. While you wait, test users stay connected, and adding or removing test users is still possible; the same holds if the result turns out to be **Not approved**. The status label for that waiting period, which begins at submission, is **In review**.